**Memory still high after compacting and restarting**

You ran `/compact`, you restarted Claude Code, and memory usage remains high. The next move is to learn what is holding the memory, and Claude Code has a command for that. Browsing the command menu won't reveal it, because it is hidden there, so enter the whole name yourself: `/heapdump`. Keep the resulting `.heapsnapshot` file private.